**`hosting/Dockerfile`: porting a Claude Agent SDK agent to other providers**

`hosting/Dockerfile` builds the container image for the Python Claude Agent SDK research agent in the Claude Cookbook notebook "Hosting your agent". Beyond Docker, Modal and Kubernetes, the same file ports to Fly Machines, E2B, Daytona, Cloudflare Containers and Vercel Sandbox, and only the deploy command changes. Each of these providers exposes port 8000 and gives you a URL. Session persistence requires that you mount something at `/data`.